**Why a tear sheet may show "Not disclosed"**

A field marked "N/A" or "Not disclosed" can mean that the S&P Global tools failed to supply the value even after a targeted retry. That retry uses a different tool or a narrower query, such as going to the segments tool when segment detail is absent from the company summary. Filling the gap with an invented figure or an estimate from training knowledge is prohibited. These are the missing-data instructions that S&P Global's tear-sheet skill, in the GitHub repository anthropics/financial-services, gives to Claude.